`platform = "aws"` switches the Anthropic Terraform provider (beta) to Claude Platform on AWS. Three more arguments go with it, shown here reading from variables declared elsewhere in the configuration:

```hcl
provider "anthropic" {
  platform       = "aws"
  aws_region     = var.aws_region
  aws_account_id = var.aws_account_id
  workspace_id   = var.workspace_id
}
```

In this mode the provider refuses `organization_id` and `profile`. It authenticates with AWS credentials rather than Claude API credentials, and it offers a smaller set of resources.